An app begun in Claude Code can be moved into a visual editor for further work. The user asks Claude to import the project, and development then continues visually on Bubble's app-building platform. Bubble's listing in the Claude marketplace includes this among the things users can request from Claude through the Bubble MCP, the connection between Claude and Bubble that is in beta.